**Intuit TurboTax in the Claude Marketplace**

Intuit TurboTax is one of the plugins listed in the Claude marketplace on claude.com. Its listing sums up its purpose in one line: "Estimate tax refunds and connect with live tax experts." That line names two jobs, producing an estimate and reaching a human expert. This passage concentrates on the first.

According to the listing, the plugin delivers fast federal tax estimates and helps people discover filing options, and it does both through tools powered by Intuit TurboTax. The qualifier matters, because federal tax is the kind of tax that the listing says it estimates.

The suggested starting point is what the listing calls "a simple tax estimator." It is described as doing two things. First, it guides the user through the information that is needed. Second, it shows the result along the way, so the user can see the refund, or the amount owed, while working through the estimator.

Three tools appear on the Intuit TurboTax listing, under these exact names:

- `tax_filing_options`
- `tax_estimate`
- `expert_search`

The wording of those names echoes the plugin's description. Filing options appear in the first name, estimates in the second, and experts in the third. A reader who remembers the one-line summary about refunds and live tax experts can therefore recall two of the three identifiers, with filing options supplying the remaining one.